A retail chain set up a claude.ai project for each new store ahead of opening day. The developer who labels projects by region finds that the unopened stores are missing from both his spend export and his usage data.

Those two sources list only projects with spend or activity. List projects in the Compliance API is the source with full coverage: it returns every project, including deleted classic projects and projects that nobody has used. The project ID is in the `id` field, and that value goes to the project tag endpoints (beta).

Two things are required: the Compliance API turned on, and a key with the `read:compliance_user_data` scope. That scope can read every chat, file, and project in the organization, so it belongs on a separate key from the one that sets tags. He should also expect deleted classic projects among the results.